**Status and availability of thinking across tool calls**

Stable status applies to thinking across tool calls, the pattern in Anthropic's tutorial where Claude reasons between the calls of a tool loop. It is marked stable on the Claude API, Amazon Bedrock, Amazon Bedrock (bedrock-runtime), Claude Platform on AWS, Claude Models on Google Cloud (Anthropic managed), Claude Models on Google Cloud (Google managed) and Microsoft Foundry. The feature is also marked eligible for zero data retention (ZDR), with the caveat that restrictions apply to Covered Models.